To save time, a developer at a print shop with a Claude proofreading tool plans to build Anthropic's seven IAM roles quickly in her own tooling and let the Console's test button catch any typos in the policies.

That plan has a gap. For customer-owned storage on Amazon S3, a feature of Enterprise Frontier Safeguards (EFS, in beta), **Test setup** in the Claude Console's **Connect storage** dialog checks the bucket, its key and the roles for Sealed Safety Data. It does not read any role's permissions or its trust policy, so a passing result doesn't show that her copies match.

The comparison is her job. For every role, she checks both the permissions and the trust policy against the CloudFormation template. In each trust policy, the external ID is the only value she sets.